**Worked example: confirming a move to Claude API version `2026-10-21` from Python**

A developer maintains a service that calls the Claude API with the Anthropic Python SDK. She wants its requests to use API version `2026-10-21`.

**Step 1: find the SDK release she needs.** All Claude API requests carry an API version. In the Python SDK, that version is set by the package's major version: it is the API version that was current when that major version was released. The earliest release using `2026-10-21` is 2.0.0, so that is her target.

**Step 2: upgrade, then check at runtime.** After upgrading, she sees no sign of the new features she expected. In that situation the probable explanation is an environment still running an older copy of the package. She adds a version print ahead of an ordinary request:

```python
import anthropic

print(anthropic.__version__)

client = anthropic.Anthropic()

message = client.messages.create(
    max_tokens=1024,
    messages=[{"role": "user", "content": "Hello, Claude"}],
    model="claude-opus-5-6",
)

for block in message.content:
    if block.type == "text":
        print(block.text)
```

The client reads its key from the `ANTHROPIC_API_KEY` environment variable by default.

**Step 3: read the output.** The first printed line reports the SDK version that this process is using. Hers is below 2.0.0, which means the service is still on an older major version and therefore on an earlier API version.

**Step 4: fix the environment.** She installs 2.0.0 in the environment that the service runs from and starts the script again. This time the first line reads `2.0.0`, and her requests use `2026-10-21`.